**Decision guide: which `/architecture` mode fits the task?**

The `/architecture` skill in Anthropic's Engineering plugin has three modes. Its description names four situations that call for the skill, and matching your situation to a mode shows how to phrase the request.

**Are you choosing between technologies, or documenting a design decision with its trade-offs and consequences?** Ask for an Architecture Decision Record (ADR), a written record of the decision. The skill's sample prompt for this mode is "Should we use Kafka or SQS for our event bus?" That prompt names two candidates, which matches one of the skill's tips: state your options even if you lean toward one, since the analysis is more balanced when the alternatives are explicit.

**Is there already a system design proposal that needs review?** Use the mode for evaluating a design. The sample prompt is "Review this microservices proposal".

**Are you designing a new component from requirements and constraints?** Use the system design mode, whose sample prompt is "Design the notification system for our app".

**Do you need detailed frameworks?** For requirements gathering, scalability analysis and trade-off evaluation, `/architecture` directs you to another skill, `system-design`.

**Are your team's tools connected?** The skill adds instructions that depend on connectors, which it names by placeholder. With a knowledge base (`~~knowledge base`) connected, Claude is told to look for prior ADRs and design docs and to find relevant technical context. With a project tracker (`~~project tracker`) connected, Claude is told to link related epics and tickets and to create implementation tasks.